The support lead at a travel company gets messages from customers in many countries and wonders how widely an automated agent can cover languages before someone has to train it separately. Anthropic's case study of ASAPP, a contact center AI company that uses Claude to power its customer service solutions, offers one reported number. It lists 61 languages as supported without additional training. That figure is one of two headline results in the case study, next to a 25-40% improvement in core business metrics versus other AI models. The support lead should cite it as Anthropic's published claim about ASAPP's Claude-powered customer service. The case study gives the count of 61 but does not list the individual languages or name the Claude model version.